# Decision Guide: Choosing an LLM-Enhanced or Multi-Language Sample for Zoom Team Chat

Anthropic's knowledge-work-plugins repository on GitHub hosts a partner-built Zoom plugin whose Team Chat skill includes a sample-comparison matrix. The matrix helps a developer pick a sample shape, that is, a kind of Team Chat or chatbot example project, before writing an integration. It sets four shapes side by side: a minimal webhook bot, a full chatbot sample, an LLM-enhanced bot and a multi-language sample. The questions below cover the last two.

**Should the bot summarize or behave as an assistant?**
If so, the matrix favors the LLM-enhanced bot, a bot that uses a large language model. It is rated a good reference for two tasks, prompt assembly and response shaping. The caution attached to it is that this shape demands stricter design for latency and for fallback.

**Does the integration need parity across runtimes?**
Where matching behavior across runtimes is required, the matrix names the multi-language sample. Its value lies in letting a developer compare auth and verification patterns. The warning here is that feature coverage often drifts between languages, so one language's version may not cover the same features as another's.

**Is the answer to both questions no?**
The two remaining shapes in the matrix, the minimal webhook bot and the full chatbot sample, are then the ones to examine.

**Is the answer to both questions yes?**
Each need maps to a different row of the matrix, and each row carries its own watch-out: latency and fallback design for the LLM-enhanced bot, and uneven feature coverage for the multi-language sample.